**Older plugin versions can look narrower than they are**

A plugin version stored some time ago may carry a classification that understates what it can do on members' machines and beyond. The cause is timing: the server normally classifies a version when it is stored, under whichever rules applied then. In the Plugins API for Claude Enterprise organizations, the affected field is `reach`, so a version's age is worth considering when reading a value such as `contained`.